A partial period, a gap in the series or an unusual baseline can itself be the explanation for a change in a metric. The merchant agent in Anthropic's anthropics/commerce-agents repository confirms a movement before explaining it, after reporting what moved, the size of the move and the baseline, and it stops when one of those three accounts for it. A confirmed movement is located by segment: the agent names the segment behind most of it and gives that segment's share. For a falling average, it distinguishes a lower level from a cheaper mix if the series reveal which. These steps come from the `performance-insights` skill.